When a hook in a Claude Code mod grows long, its logic can move into a helper that still calls the mods API. Where that helper lives decides whether the mod validates. A helper nested inside the hook, or written as a method, cannot receive the API object, and validation fails. Declare it at the top level of the file that holds the hook instead, and give it `$` as an argument. The `read` and `update` functions used by `$.state` can also be given `$`.